**Telling blocked developers where to ask for a higher limit**

A developer stopped by a spend limit on a Claude apps gateway receives a `429 billing_error`, and unless an administrator configures more, it carries just the default message. To point that developer somewhere useful, supply a complete instruction, for example the Slack channel or link where increases are requested. The gateway adds the text to the error exactly as written, taking it from `blocked_message` under `admin` in `gateway.yaml`.

```yaml
admin:
  admin_groups: [platform-finops]
  blocked_message: request an increase at https://go.example.com/claude-limits
```